**Sample code for refusal fallbacks?**

*Need official examples of handling refusals with a fallback in the Anthropic Java SDK. Do they exist?*

They do. Look under `examples/` in `https://github.com/anthropics/anthropic-sdk-java` for the refusal-fallback / `fallbacks` programs. They cover three things: registering middleware on the client side, fallback state, and the server-side `fallbacks` parameter. Java isn't a special case here. The Python, TypeScript, Go, Ruby, C# and PHP SDK repositories carry refusal-fallback examples in their own `examples/` directories too. Rust is the one Anthropic SDK repository that lacks them. The examples are runnable programs, and they give you the exact Java syntax to work from.